A nurse complained about discrimination on her ward and was moved to a worse schedule soon after. The hospital's in-house attorney wants to sort the timeline by what she would have to prove. In Anthropic's claude-for-legal repository, the claim-chart skill's template for Title VII retaliation rests on *Burlington N. & S. F. R. Co. v. White*, 548 U.S. 53 (2006), and *University of Texas Southwestern Med. Ctr. v. Nassar*, 570 U.S. 338 (2013).

It gives three prima facie elements. Protected activity means opposing discrimination or participating in a proceeding. A materially adverse action is one that would dissuade a reasonable employee from engaging in protected activity. The third element is a but-for causal connection between the two. The attorney maps the complaint to the first, the schedule change to the second, and the reasons behind the change to the third, after confirming the baseline against the jurisdiction's pattern instruction.